**Style guide entry: typed parameters first, `extra_` options by exception (Anthropic Ruby SDK)**

*Rule 1: build documented parameters with the typed classes.* The SDK provides RBI definitions for the Sorbet type checker, so a message can be written as `Anthropic::MessageParam.new(role: "user", content: "Hello, Claude")`. Expect these definitions to improve between releases. The gem follows SemVer conventions and counts improvements to its non-runtime `*.rbi` and `*.rbs` files as non-breaking.

*Rule 2: send an undocumented parameter through `request_options:`, using a value that the codebase controls.* Any endpoint accepts this mechanism, and an undocumented response property is read with brackets.

```ruby
anthropic = Anthropic::Client.new
value = "example"

message = anthropic.messages.create(
  max_tokens: 1024,
  messages: [Anthropic::MessageParam.new(role: "user", content: "Hello, Claude")],
  model: :"claude-opus-5-6",
  request_options: {extra_body: {my_body_parameter: value}}
)

puts(message[:my_undocumented_property])
```

*Rule 3: never fill `extra_query`, `extra_body` or `extra_headers` from untrusted input.* When one of their keys matches a documented parameter, the `extra_` value wins. In the call above, a `model` key inside `extra_body` would override `:"claude-opus-5-6"`, however carefully the documented arguments were typed. For security reasons these three options are reserved for trusted data, and reviewers should ask where both the keys and the values come from.

*Rule 4: call an undocumented endpoint with `anthropic.request`.* It takes `method:`, `path:`, `query:`, `headers:` and `body:`, and the call still benefits from the client's authentication and retries.